Bea's dashboard for a customer support team won't compile. Her Go helper was declared to accept a page of `anthropic.BetaManagedAgentsMemory` values, and she passed it the result of the call that enumerates the notes in a store. The compiler reports mismatched types.

The cause is the return type in the Anthropic Go SDK. The beta method `client.Beta.MemoryStores.Memories.List`, which lists the memories in a memory store with GET `/v1/memory_stores/{memory_store_id}/memories`, returns a page of a union type: `*pagination.PageCursor[anthropic.BetaManagedAgentsMemoryListItemUnion]`.

```go
// params is an anthropic.BetaMemoryStoreMemoryListParams
var page *pagination.PageCursor[anthropic.BetaManagedAgentsMemoryListItemUnion]
page, err = client.Beta.MemoryStores.Memories.List(ctx, memoryStoreID, params)
```

The plain `*anthropic.BetaManagedAgentsMemory` type is what `New`, `Get` and `Update` return on the same service. Bea changes her helper's parameter to the union page type so that it matches what `List` delivers.